A setup script that creates an environment, updates a deployment, or saves a vault credential needs review if it runs inside a cloud sandbox with `limited` networking and `api.anthropic.com` is an allowed host. The same holds for sandbox code that creates or updates agents or sessions, or that changes a memory store through an API call. All of these Claude Managed Agents (beta) operations are cases where the Claude API restrictions on limited sandboxes matter, and affected calls should be moved out of the sandbox.